Google Cloud Agent Platform needs three things before approved Cyber Verification Program (CVP) access works: link your project, turn on your tier, and set up data sharing. The steps repeat for each project. Linking happens under Linked accounts in Anthropic's Verification Portal, and the tier is turned on under Programs. In Model Garden, open the Claude model and accept the Advanced AI Safety Addendum. Data sharing is turned on for each model and location used, by setting `dataSharingEnabledProvider` to `ANTHROPIC` with Google's `setPublisherModelConfig` API.